Access grows step by step when an organization moves past its pilot: role-based access control (RBAC) groups are added progressively, and further app connectors are turned on as each team needs them. The people side happens team by team as well, with a local champion appointed to help colleagues, two or three high-value workflows picked for delegation to Claude, and onboarding sessions tailored to the department. This is Anthropic's recommended approach for expanding Claude Cowork across an enterprise.